Noteplan, an MCP server listed as a plugin in the Claude marketplace, does more than work with notes and tasks in the NotePlan app on macOS. Its listing says that it can also control the app's plugins, themes and templates. Among the tools that the server provides, two carry matching names: `noteplan_plugins` and `noteplan_themes`.